**`auto` and calls the server finds safe**

`auto`, the Claude Managed Agents permission policy under which the server evaluates each tool call, treats a call it judges safe the way `always_allow` would. The tool executes at once, the client is not asked for confirmation, and no human looks at the call before it takes effect. Custom tools differ because the application executes them: a safe custom tool call is sent to the client marked `allow`.